**Auto mode in Claude Code has several settings. Which one do we actually have to fill in for our company?**

For most organizations, `autoMode.environment` is enough. Auto mode sends Claude Code's tool calls through a classifier instead of showing routine permission prompts, and this field is where you tell that classifier which repos, buckets, and domains you trust. The classifier uses the list to work out what "external" means for you. Any destination missing from it is regarded as a potential exfiltration target, which explains why a write to an unlisted team bucket gets blocked. Put the block in `~/.claude/settings.json`, managed settings, or `--settings` JSON, because the classifier ignores `autoMode` in a project's `.claude/settings.json` and `.claude/settings.local.json`.